**Questions and answers: skills and agents in /plugin-dev:create-plugin**

*Where does a new slash command go in a Claude Code plugin?*
According to the plugin-dev toolkit's `/plugin-dev:create-plugin` command, a user-invoked slash command in a new plugin should be written as a skill at `skills/<name>/SKILL.md`. The command describes the `commands/` directory as a legacy format.

*Does a plugin that uses `commands/` behave differently?*
No. The command states that both formats are loaded identically and that file layout is the only difference. It still accepts `commands/` as a legacy alternative.

*What must be decided about a skill before it is built?*
Phase 3, the detailed design phase, lists the trigger, the knowledge the skill provides and its level of detail. A user-invoked skill adds three points: its arguments, its tools, and whether it is interactive or automated.

*What about an agent?*
An agent handles autonomous tasks. Phase 3 asks whether it should trigger proactively or reactively, which tools it needs, and what its output format should be.

*How long should a skill be?*
The command's core principles call for progressive disclosure, meaning lean skills supported by references and examples. They also direct Claude to follow patterns from plugin-dev's own implementation.

*What help does Claude use along the way?*
The principles tell Claude to load plugin-dev skills with the Skill tool as the need arises, naming plugin-structure, hook-development and agent-development as examples. For AI-assisted development they point to three agents: agent-creator, plugin-validator and skill-reviewer. Progress across all phases is tracked with TodoWrite.